**Leftover turns after moving results up**

An interlibrary loan assistant is converting its async lookups into ordinary calls, each with one final result. The developer has already written the final availability data into each call's first result, but the later deliveries still sit in the history.

For the Messages API conversion, those late results, the extra `tool_result` blocks that followed a call's first result, must come out of `messages`. Some `user` messages held nothing else, so any that end up empty should be dropped entirely. Then look at the tail of the conversation. Deleting the last delivery may leave a response from Claude as the final message; in that case, add a `user` message after it, such as the patron's next question. On a message thread, apply these edits to your own copy and replay it in a new create request.